A data engineer at a publishing house is building a warehouse table that shows how much of each editor's Claude spend comes from input, output and caching. She made the column for the kind of token mandatory, and some rows fail to load because it is empty.

Those rows come from the legacy Get Per-User Cost endpoint, `GET /v1/organizations/analytics/user_cost_report`, available on Claude Enterprise with a `read:analytics` API key. Its `token_type` field holds a value when the row's cost component, `cost_type`, is `tokens`. Otherwise it is null, as on `web_search` or `code_execution` rows. Her column must allow null and accept these five values:

- `cache_creation.ephemeral_1h_input_tokens`
- `cache_creation.ephemeral_5m_input_tokens`
- `cache_read_input_tokens`
- `output_tokens`
- `uncached_input_tokens`

When `group_by` includes `cost_type` or `token_type`, the `requests` count is null, so she reads it from the ungrouped response. New integrations should use `GET /v1/organizations/analytics/cost`.